`evaluation` was added to Claude Managed Agents (beta) tool use events after some events had already been recorded, and those earlier events omit it. The field names the permission policy behind a call's outcome, so for an event without it you infer the policy from `evaluated_permission`. A value of `"allow"` should be read as `always_allow`, and a value of `"ask"` should be read as `always_ask`.